Developers of MCP (Model Context Protocol) clients can make localhost impersonation (an attacker borrowing the client's metadata URL and local port to capture the authorization code) more expensive even without iOS DeviceCheck or Android Play Integrity. They host a server-side signing component that attests to the client's identity through another mechanism, for example the normal login flow. Some risk remains: requests could be proxied by an attacker to that signing endpoint, so credential compromise and replay become less likely but stay possible. SEP-991, created 2025-07-07 and since finalized, outlines this use of JWKS with short-lived JWTs for Client ID Metadata Documents.